Account research is a sales use case for Claude Cowork. It produces a one-page brief on a target account that answers two questions: what has changed at the company, and where the seller fits. To build the page, Claude draws on three kinds of material, namely the history held in the seller's CRM (customer relationship management system), public signals about the company, and the seller's own notes.